An HR generalist at a hotel chain, Farid, has seen answers that paraphrase a rule and stop there, leaving out the exception that mattered. Before he points front-desk staff to a new assistant, he wants to know how its answers get built.

The policy-lookup skill in Anthropic's human-resources plugin gives Claude a five-step method for each policy question:

1. Search the knowledge base for the relevant policy document.
2. Give a clear, plain-language answer.
3. Quote the specific policy language.
4. Note any exceptions or special cases.
5. Point to whom to contact for edge cases.

Steps three and four speak to Farid's concern. An employee who asks about bereavement leave is meant to see the actual wording beside the explanation, along with any exceptions. The fifth step names a contact for unusual situations that need a person's attention.